**Decision guide: should a demand letter become a tracked matter in the litigation-legal plugin?**

The `/demand-draft` skill belongs to the litigation-legal plugin in Anthropic's claude-for-legal GitHub repository. Once the letter is drafted and the post-send checklist is written, the skill tells Claude to assess whether the demand is material and to offer to create a tracked matter, meaning an entry in `~/.claude/plugins/config/claude-for-legal/litigation-legal/matters/_log.yaml`.

Three questions set the default answer:

1. Is the demand type `cease-desist`, `breach-cure`, `employment-separation` or `preservation`?
2. Does the dollar value of the desired outcome reach or exceed the medium-severity band set in the plugin's `CLAUDE.md`?
3. Is the counterparty a customer, a competitor or a frequent adversary according to the landscape, the picture of disputes that the plugin captures at cold-start?

A single yes makes the default "create a matter." When all three answers are no, the default is not to create one.

Claude is told to put the call to the user in this form:

> Materiality heuristic: [result]. [One-sentence reason.]
> Create a tracked matter in `~/.claude/plugins/config/claude-for-legal/litigation-legal/matters/_log.yaml`? (default: [yes/no])

The prompt carries only a suggestion. Deciding materiality is on the skill's list of things it does not do, and the user's call is the record.

Accepting the offer leads to a handoff. The skill has Claude trigger `matter-intake` with six items already filled from the demand intake: counterparty, type, jurisdiction, `source: demand-letter`, initial theory and internal stakeholders. The user then reviews those pre-filled fields and confirms them.